**Inference hooks, `found` answer: what exactly do I match on?**

Match on GUIDs. When `sensitivity_labels.type` in a file frame is `found`, the `labels` field lists the Microsoft Purview labels Anthropic found in the file, up to 16 of them. Your AI security server compares each entry's `label_id` with the GUIDs of the labels you block, and returns a deny if any of them matches.

Build that GUID list down to the sublabel level. A file names only the label someone actually applied, so a sublabeled document won't match a list that holds just the parent's GUID. Microsoft's [Create and configure sensitivity labels and their policies](https://learn.microsoft.com/purview/create-sensitivity-labels) shows how to list them. File checks are a beta feature of Inference hooks for Claude Enterprise.